**A teammate says lowering the temperature makes a model like Claude more inventive. I thought it was the reverse. Who's right?**

You are. Temperature is the parameter that controls randomness in a language model's predictions during text generation, and the creative end is the high end. At higher temperatures the output becomes more creative and diverse: the phrasing can come out several different ways, and in fiction the answers themselves can vary too. At lower temperatures the output is more conservative and more deterministic, holding to the most probable wording and the most probable answers. "More deterministic" is relative, though. On the Claude API, even a temperature of 0 does not make results fully deterministic, so identical inputs might still return different outputs from one call to the next.